Verification, deduplication, and ranking stages in a code-review harness change what Claude Opus 4.8 should be told at the earlier finding stage. If any of those stages exists, state explicitly that the model's job while finding is coverage rather than filtering. Moving confidence filtering out of the finding step often helps. A prompt containing this line can be used even when the harness has no actual second step:

```text
Do not filter for importance or confidence at this stage - a separate verification step will do that.
```